**Manifest fields `name`, `displayName`, and `description`**

`name` is the field that a plugin manifest must declare when a plugin or version is uploaded through the Plugins API (Claude Enterprise only). It allows lowercase letters from any alphabet, digits, and hyphens, up to 64 characters; uppercase letters, spaces, underscores, and other punctuation are rejected. `displayName` is capped at 64 characters and `description` at 500. The upload holds exactly one manifest, located at `.claude-plugin/plugin.json`.

```json
{
  "name": "release-notes",
  "displayName": "Release Notes",
  "description": "Drafts release notes."
}
```